The science fair has been postponed by a week. A teacher who codes built a project-feedback tool on the Claude API with a credential set to last 7 days, and now he's hunting for a way to push its end date back.

No such edit exists. A Developer API key gets its expiration once, at creation, on the API keys page of the Claude Console (`platform.claude.com/keys/api-keys`). After that it can't be lengthened or shortened.

His fix is a second key with a better-fitting lifetime. The form offers presets of 3 hours, 1 day, 7 days and 30 days, a custom date and time, and **Never**. A custom date just past the rescheduled fair covers the event. If his organization has a maximum expiration policy, presets and custom dates stop at that maximum and **Never** isn't offered.